**Q: With outside writes blocked in Claude Code, can Claude still save its plans and memory? Also, `.claude/settings.json` is inside my project, so it should be editable, right?**

Plans and memory are fine. Under `permissions.blockWritesOutsideWorkingDirectories`, several of Claude Code's own files remain writable, such as plan files, the scratchpad, a background session's `tmp` directory, and `.md` files in the project's auto memory. The memory exception excludes a directory that `autoMemoryDirectory` names in repository settings.

Settings files are another matter. Claude Code refuses writes to them even inside your working directories, because a settings file can lift the block. Adding directories doesn't change that, so make those edits yourself.